`multipleOf`, like `minimum` and `maximum`, is a numeric argument of the `#[Constrained]` attribute that the Claude API does not enforce. For structured outputs (Claude responses that follow a JSON schema), the Claude PHP SDK does three things with these numeric constraints: it removes them from the schema it sends, appends them to the field's description, and validates the response against them.

```php
#[Constrained(minimum: 15, maximum: 120, multipleOf: 15)]
public int $meetingMinutes;
```